Nacho Marcos is Head of Enterprise Platform and Monetization at Magnific, the AI creative platform whose agent is built on Claude. Speaking about Magnific's plans for payments made by agents, he said: "Agents arrive with a brief and a budget. We want Magnific to be among the first creative platforms they pay for directly, with a plan ready for whoever comes back every day."